**Glossary: tab reporting in the browser use tool**

These terms appear in results for the Claude API's browser use tool (`browser_toolset_20260801`), whose calls your application executes on models such as `claude-sonnet-5`. Breaking a rule given here produces an `invalid_request_error`.

**Member result.** The `tool_result` that answers one of the toolset's member tools, such as `navigate` or `left_click`. Its `content` may hold `text`, `image` and `browser_state` blocks and no other type.

**`browser_state`.** The structured block that tells Claude about tabs and events. A result holds one at most. It has no place on an `is_error: true` result, nor on a result for a tool outside the browser toolset.

**`tabs`.** The inventory of open tabs inside the block. No `tab_id` may repeat, and a list with any entries marks exactly one of them `active: true`. Fields must stay within their limits.

**`state_changes`.** The list of events to report. With no events, leave the field out (or the whole block, where it is optional), because an empty array is rejected. An entry carries only the fields that its `type` declares.

**`tab_opened`.** A state change announcing a new tab. Its `tab_id` has to be present in the same block's `tabs`.

**`download_id`.** The identifier you assign to a download. Within one block it appears in a single state change.

**Tab-management members.** `new_tab`, `switch_tab`, `close_tab` and `list_tabs`. The API renders their successful results from the block, so `content` is exactly one `browser_state` block, with no text or image beside it. A `new_tab` result also includes exactly one `tab_opened`, and it matches the active tab.